A warehouse assistant streams replies and calls an inventory tool. Now and then it receives a refusal along with half-written tool input, even though backup models are configured.

Server-side fallback, a Claude API beta (header `server-side-fallback-2026-07-01`), normally retries refusals on another model, and that model can call tools just as the requested one can. The exception is a stream in which a tool-use block is still open. Whether it's a client tool, a server tool or an MCP tool, the API returns the refusal without retrying, and the open block's input can be cut off.

The assistant's code shouldn't assume that input is complete. The refusal can still carry a token for the developer's own retry, so it is worth checking for one. For jobs that don't need live output, a non-streaming request without a schema is retried at this same point.